**Adding a Google host as an allowed domain in Claude Tag**

A new allowed domain entry in Claude Tag is **Read-only**, so set these under **Advanced** before clicking **Add**:

* **Methods**: select **Custom**, then choose `POST` and the other methods Claude needs on that host.
* **Path patterns (optional)**: for a shared host such as `storage.googleapis.com`, enter the start of each needed path, as in `^/example-bucket/`.

The entry's limits apply even when the channel's environment allows the host. Path patterns can't stop Claude from sending data to other Google customers' projects on a shared host whose paths don't name your own bucket or project.